Signers of online petitions can leave a short remark, and the civic-tech team behind the site sends each one to Claude with the question "Is this okay?". Nothing in that question says what the site actually forbids.

Moderation with Claude works only when Claude interprets the application's requirements correctly, so the first step is a prompt that defines them. Anthropic's Python moderation examples put the content to assess inside `<message>` tags and list the unsafe categories, one per line, inside `<categories>` tags:

```python
unsafe_categories = ["Hate", "Privacy", "Violent Crimes"]
unsafe_category_str = "\n".join(unsafe_categories)

assessment_prompt = f"""
Determine whether the following message warrants moderation,
based on the unsafe categories outlined below.

Message:
<message>{message}</message>

Unsafe Categories:
<categories>
{unsafe_category_str}
</categories>
"""
```

The full prompt continues with the JSON format for the answer. The category list can be customized to the petition site's needs. All Claude models have built-in safety behaviors, so particularly dangerous content might be moderated regardless of the prompt.